**Decision guide: which Bash limit to change in Claude Code**

Four environment variables set limits on shell commands that Claude Code runs as tools. The three timeouts are in milliseconds.

| You want | Variable | Default |
|---|---|---|
| A longer default for foreground commands | `BASH_DEFAULT_TIMEOUT_MS` | 120000 (2 minutes) |
| A higher timeout the model may set itself | `BASH_MAX_TIMEOUT_MS` | 600000 (10 minutes) |
| More time for background commands only | `BASH_DEFAULT_BACKGROUND_TIMEOUT_MS` | 30-minute limit |
| More output read back | `BASH_MAX_OUTPUT_LENGTH` | 30000 characters |

**Foreground commands.** The first two variables cover both the Bash and PowerShell tools. The effective ceiling for a foreground command is whichever of the two values is larger.

**Background commands in unattended sessions.** These have their own time limit, which requires Claude Code v2.1.285 or later, and the foreground variables can affect it. A `BASH_DEFAULT_TIMEOUT_MS` above the default background limit replaces that default. An effective foreground ceiling longer than 2 hours becomes the background maximum too.

If foreground timeouts should stay as they are, choose `BASH_DEFAULT_BACKGROUND_TIMEOUT_MS` and set it above `1800000`. It needs v2.1.336 or later, is capped at the background maximum (2 hours by default), and is ignored in a `-p` run whose prompt you pass as text.

**Output size.** `BASH_MAX_OUTPUT_LENGTH` controls how many characters of bash output Claude Code reads back into a command's result, up to a maximum of 150000. Check your settings first: when the `bashOutputMaxChars` setting is set, Claude Code ignores the variable.